**Q: All the requests in my Claude batch share one long document. Can I cache it, and will every request after the first get a cache hit?**

Prompt caching, which reuses a shared prompt prefix marked with `cache_control`, does work with the Message Batches API. A hit on every later request isn't promised, however. Batch requests run asynchronously, possibly at the same time and in any order, so there is no dependable "first" request, and cache hits are best-effort.

Typical hit rates range from 30 percent to 98 percent depending on traffic patterns. To improve your odds, put identical `cache_control` blocks in every request and share as much cached content as possible. The caching and batch discounts can stack.